Claude Motion turns material that a user already has into animations. It works with four kinds of content: charts, text, shapes, and images. In the Claude changelog, Anthropic files Claude Motion under the product Claude and the feature Artifacts, with Team and Enterprise as the account types on which it is generally available.